**Keeping a live artifact before deleting its chat**

Deleting a chat in Claude Desktop on third-party (3P) also deletes the live artifacts, designs, and slide decks made in it, so copies should be saved first. Designs and decks are kept by exporting them to a file. A live artifact is kept as a non-interactive PDF that captures the page's current appearance. The command is in the open artifact's **⋯** menu: versions earlier than 20.3155.0 call it **Download as PDF**, while 20.3155.0 and later use **Export** followed by **PDF**.